An agent that processes survey exports for a market research tool has left the host with no free space. The developer needs to remove something before the database can restart.

Self-hosted Claude Managed Agents on Docker Compose keeps session files in volumes named `<project>-ws-<session-id>`. List them and pick one from a session that is no longer needed:

```bash
docker system df -v
```

Next, find that session's container:

```bash
docker ps --filter label=cma-server.session=<session-id>
```

Stop it with `docker stop`, which removes the container as well. Repeat this for any session that is filling the disk, such as the survey job itself. After saving any files worth keeping, delete the chosen volume:

```bash
docker volume rm <volume-name>
```

That command deletes the volume's files permanently.